`seedance-2.0-i2v` is a model that the QuickDesign skill's UGC video pipeline allows in only two cases: the user explicitly opts in, or the default `seedance-2.0-r2v` (Seedance 2.0 reference-to-video, R2V) is not in the registry. It is never a silent override, and a short script is no reason to choose it. The skill holds that giving R2V one `--reference-image` is functionally identical for the user to giving i2v an `--image`, while R2V keeps `@Image1` labels, `--reference-audio` and multiple `--reference-image` inputs.